**Installing a plugin as `name@marketplace`**

In Claude Code, naming a plugin together with its marketplace refreshes the local copy of that marketplace's catalog before the lookup. It works with `/plugin install` in a session and with `claude plugin install` in the shell:

```bash
claude plugin install name@marketplace
```

The refresh doesn't depend on the marketplace's auto-update setting or on `DISABLE_AUTOUPDATER`, though it is skipped in some cases, such as a refresh within the last 30 seconds. If it fails, the install proceeds from the cached catalog and `claude plugin install` reports `marketplace not refreshed`.